**Q: New to operating this. What exactly has to be shut down ahead of a database restore on self-hosted Claude Managed Agents so that nothing kicks off agent work?**

Three things need to stop before the restore: your own workers, the applications that call the server, and the component that starts sandboxes.

That last component depends on how you deploy:

- **Docker Compose:** stop the `sandbox` service.
- **Kubernetes:** scale each `cma-dispatcher` Deployment to 0, covering all of them if you have several.

Kubernetes has a catch. Sandbox pods that already exist keep running after the dispatcher is scaled down, so you must separately stop each sandbox that you suspect. If Argo CD or a similar tool manages the deployment, disable its automated sync first, since it can restart what you just stopped.